**My logs show only an opaque id whenever a phase begins. Am I missing a `name` field on `workflow_run.phase_started`?**

There isn't one. In Claude Managed Agents (beta), `workflow_run.phase_started` carries `workflow_run_id` and `workflow_run_phase_id` only, with no phase name. Names live in the `phases` list that arrived earlier on `workflow_run.created`, where each declared phase of the dynamic workflow has an `id`, a `name` and a `description`.

Today `workflow_run_phase_id` is always the `id` of an entry in that list, but the API doesn't promise it will stay so. Save the list per run, look the name up, and fall back to the id. In Python, with phases as dictionaries:

```python
def phase_label(phases, workflow_run_phase_id):
    names = {p["id"]: p["name"] for p in phases}
    return names.get(workflow_run_phase_id, workflow_run_phase_id)
```